A 20% cut from Claude Opus 5's per-token prices gives rates of $4 for every million tokens of input and $20 for every million tokens of output, and those are Anthropic's prices for Claude Opus 5.5. The 20% figure describes the input and output rates only. It is separate from Anthropic's estimate that Opus 5.5 costs about 40% less to run than Opus 5 on typical workloads.